**`::fromEnvironment()` and `::withCredentials()` on `Anthropic\Bedrock\Client`**

Both static constructors produce an `Anthropic\Bedrock\Client`, and either may be used. This class in the Anthropic PHP SDK works with Amazon Bedrock (`bedrock-runtime`) and is intended for the `InvokeModel` API. Applications on `bedrock-mantle` use `Anthropic\Bedrock\MantleClient` instead. The comment in the second call stands in for its arguments.

```php
use Anthropic\Bedrock\Client;

$client = Client::fromEnvironment();
// or
$client = Client::withCredentials(/* ... */);
```